**What do I need in place before my first call to Claude Platform on AWS?**

Five things. First, you need an active AWS account with a subscription to Claude Platform on AWS, the Anthropic-operated Claude API that you reach through AWS. Second, install and configure the AWS CLI. Third, enable outbound web identity federation on the account, which is a one-time step. Fourth, find your workspace ID, which starts with `wrkspc_`.

The fifth item is IAM permissions: `aws-external-anthropic:CreateInference` on your workspace, plus `sts:GetWebIdentityToken` and `sts:TagGetWebIdentityToken`. Callers that authenticate with an API key also need `aws-external-anthropic:CallWithBearerToken`.

The federation step is this command:

```bash
aws iam enable-outbound-web-identity-federation
```